# Worked problem: nine verified events, ten leaves

**Problem.** An engineer collects nine Access Transparency events from the Activity Feed. Their `transparency_log_leaf_index` values run from 0 to 8. The latest signed checkpoint of the organization's transparency log (beta, served by the Compliance API) reports a size of 10. What can the engineer conclude?

**Step 1: interpret the indexes.** The field gives an event's position in the log, counted from zero. A log of size 10 has positions 0 through 9, so position 9 is unaccounted for. At this stage even the nine events are unconfirmed, because an index is a pointer and proves nothing until inclusion is verified.

**Step 2: verify inclusion.** All nine inclusion proofs pass. Each one speaks for a single event the engineer was served. Together they still do not show that the feed listed every leaf (log entry).

**Step 3: read the log directly.** The log's entry bundles contain every leaf, so the engineer reads them to see the full set of committed events, including the one at position 9.

**Step 4: consider ordering.** An event that becomes eligible for the feed is appended to the log first and served on the feed second. A leaf can therefore briefly be visible before its event appears on the feed, and that gap is not a discrepancy.

**Step 5: state the scope.** A leaf is a deterministic serialization of an event's documented fields, and proofs cover only fields that a leaf version includes. The engineer's report groups events by `workspace_uuid`, which no leaf version includes, so that grouping rests on an unproven value. Any field added to events in the future is likewise uncovered until a leaf version takes it in.